**Q: So a fallback model answered one turn in my message thread on the Claude API, and then my next turn came back `thread_not_found`. What happened, and how do I keep the conversation going?**

A message thread (the Messages API beta `message-threads-2026-08-12`, which holds a conversation server-side) keeps one model. A response written through server-side `fallbacks` has a `fallback_message` entry in `usage.iterations`, and the API doesn't store it. That leaves nothing to continue from.

Check `usage.iterations` after each response. When the entry is there, send the full conversation from your own copy, including that response and your next message, in a new request with `"thread": {"type": "create"}`. Keep the server-side fallback beta header on it alongside the threads header. The SDK's thread helper does this automatically.